Tenant restrictions in Claude for Government, which limit the tenants reachable from an agency's network, have nothing to enable on the Claude for Government side. The presence of the `Anthropic-Allowed-Tenant-Ids` header on a request is the only thing that activates them. As a result, the restriction starts the moment the agency's proxy begins injecting the header, and it applies only to traffic that passes through that proxy.